**The Code tab as an SSH route in CMEK organizations**

The **Code** tab of the Claude desktop app offers an alternative for members who can't select **Add compute**, the option that connects a machine for Claude Science. It applies in organizations that use customer-managed encryption keys (CMEK) and have **Chat and Cowork unified** on, and only to members outside HIPAA organizations. The member adds an SSH connection in the tab and starts a session on it. Next, in a new chat, they ask Claude to use that machine over SSH.